How literally will a model take a conditional reminder? A developer making an event-seating planner expects hers to file the suggestion away and ask for help some turns later, if at all.

Her planner uses the advisor tool, a beta on the Messages API (header `advisor-tool-2026-03-01`), which lets the executor model doing the task consult a higher-intelligence advisor model. The reminder is a nudge: an added user message noting that no consult has happened yet. When Anthropic tested a nudge at turn 2, most nudged attempts called the advisor immediately. The share was 98 percent on Claude Haiku 4.5 and 74 percent on Sonnet.

In those tests, then, the nudge's turn was usually the turn of the call. A call triggered before the executor has gathered context can displace a better-timed one, so she measures her executor's usual first-call turn before choosing `NUDGE_TURN`, the loop constant that sets when the reminder is sent.